**I thought Cowork projects were desktop-only. A coworker says she uses hers on the web. Who's right?**

Each of you has part of it. Projects in Claude Cowork, the workspaces that hold their own files, links, instructions, and memory, are available wherever members of a Team or Enterprise organization use Cowork, so your coworker can use them on the web if Cowork is available to her there. The desktop limit applies to one kind: a project tied to a local folder supports Cowork sessions on desktop only. If you've been working with folder-linked projects, that would explain your impression.